An operations manager at a law firm keeps an inventory of everything that staff add to Claude. A partner has asked for a plugin that finds expert-written legal instructions, and the manager needs the exact names of the tools it brings.

The plugin is Lawve AI, and its Claude marketplace listing shows two tools:

```
lawvable_search_skills
lawvable_get_skill_manifest
```

Both names begin with `lawvable_`, which is spelled differently from the plugin's name, so the inventory entry should copy them exactly. The listing gives the names without individual descriptions or parameters. It does describe what the plugin as a whole lets a user do: search a catalog of legal AI skills from inside Claude, each skill covering a specific workflow, and preview a skill's practitioner-authored instructions. The manager can record Lawve AI with these two tools and that stated purpose.